A computer science student built a chat bot for her club and set it up to be notified when things happen in Zoom, but her server has logged nothing at all. These notifications arrive through a webhook, an endpoint that receives events. The Zoom plugin for Claude, partner-built and kept in the anthropics/knowledge-work-plugins repository, covers this symptom in the error-codes reference of its team-chat skill, under "No events received".

According to that reference, there are three common causes. The endpoint may not be publicly reachable. Verification may be failing. Or the event subscription may be wrong, or set up on the wrong app or account. Her checklist follows directly: make sure the endpoint can be reached publicly, confirm that verification passes, and check that she subscribed to the right events on the right app and account.